Whether a marketing phrase is legally actionable turns on three things: the rule currently in force in the relevant jurisdiction, the substantiation that exists for the phrase, and who the audience is. That is the position of the marketing-claims-review skill in claude-for-legal, Anthropic's GitHub repository, where it belongs to the product-legal plugin. To help a reviewer spot what needs research, the skill offers five structural patterns (absolute, implied, comparative, specific factual, and vague or subjective claims) and requires the research to come before any conclusion.